**Archived projects with `projectCoordinatorEnabled` on**

Archiving a project changed in Claude Desktop v20.12914.0 (2026-12-31) for third-party (3P) deployments where `projectCoordinatorEnabled` is on. Archiving now stopped running work. Users could still read the project's chats and tasks, also in projects that had been archived earlier, but they had to unarchive the project to go on with them.